**Q: We're on Claude Enterprise. Our help desk lead needs to reach Anthropic's human support, but I don't want to make her an Owner. Is there another way?**

Yes, designate her as a support contact. On Claude Enterprise plans, Primary Owners and Owners can name support contacts, who are members able to reach human support without holding an Owner role. When a designated support contact chats with Fin, Anthropic's AI support bot, she has the option to wait for a human. By default, Admins and Owners keep human support access.

For other members, Fin handles the conversation. If one of their issues needs escalation, the Primary Owner, an Owner or a designated support contact can reach out on their behalf.